**Replacing fake status messages**

To cover the wait, a wedding seating planner cycles through canned lines such as "Shuffling tables…" while `claude-sonnet-5-6` sorts out who sits where. The lines have no link to the real work, and the developer wants something true on screen.

The Claude API can stream thinking summaries. Thinking is the reasoning Claude does before it answers, and an application can show a summary of it as it arrives, followed by the answer. The planner can fill one panel with the incoming summary and then render the seating chart.

Writing the summary has no charge, but the full thinking is billed as output tokens. When streaming, `output_tokens_details` arrives only in the final `message_delta` event, so the planner reads the thinking count there. In this usage example, 163 of 505 billed output tokens went to thinking:

```json
{
  "usage": {
    "input_tokens": 64,
    "output_tokens": 505,
    "output_tokens_details": {
      "thinking_tokens": 163
    }
  }
}
```